**Just the one-liners, please: list models with a beta header in Python, TypeScript, Ruby and PHP on API version `2026-10-21`.**

Each Claude SDK needs `beta` inserted before `models`, because the non-beta Models methods no longer take `betas`. The argument keeps its old shape. In these lines, `beta` holds the name of the beta to send in the `anthropic-beta` header.

```python
page = client.beta.models.list(betas=[beta])
```

```typescript
const page = await client.beta.models.list({ betas: [beta] });
```

```ruby
page = client.beta.models.list(betas: [beta])
```

```php
$page = $client->beta->models->list(betas: [$beta]);
```

The beta methods return `BetaModelInfo` rather than `ModelInfo`, so adjust any code that names the result type. In Ruby the beta type is `Anthropic::Beta::BetaModelInfo`.